**We run a long project across many agent sessions with Claude's memory tool. Each session arranges its notes differently. Is there a known pattern for this?**

Try the initializer-session structure. With the Claude API's memory tool (`memory_20250818`), which stores an agent's notes in `/memories` across sessions, you run a dedicated first session whose job is setup. Before any substantive work begins, it creates memory artifacts such as:

- a progress log
- a feature checklist
- references to any setup scripts

Every later session opens by reading those artifacts to recover the state of the work. Because `/memories` is pre-seeded, those sessions have a consistent structure to work within, and no session has to invent its own organization.